**What actually happened to a shopping cart or similar state that an MCP server stored in the session?**

It often did not survive, according to SEP-2567, the Model Context Protocol proposal created on 2026-03-11. The outcome depended on the client. With a client that opened a session per tool call, the state was destroyed before the next call arrived. With a client that opened one session per app launch, the state was shared across every conversation in the window and then lost on restart. With any client that did not resume sessions, it was gone once the app restarted. SEP-2567's replacement pattern is an explicit handle: a `create_basket()` tool returns a `basket_id`, and later calls such as `add_item(basket_id, ...)` pass it along.